`TracerProvider` from `@opentelemetry/sdk-trace` registers no propagator. A propagator is the OpenTelemetry component that writes trace context into request headers, and the Anthropic TypeScript SDK uses the globally registered one to send the `traceparent` and `baggage` headers. An application that uses this provider therefore makes a separate call to `propagation.setGlobalPropagator(...)`.

```typescript
import { propagation } from "@opentelemetry/api";
import {
  CompositePropagator,
  W3CBaggagePropagator,
  W3CTraceContextPropagator,
} from "@opentelemetry/core";

propagation.setGlobalPropagator(
  new CompositePropagator({
    propagators: [new W3CTraceContextPropagator(), new W3CBaggagePropagator()],
  }),
);
```